**Customers who typed their own integration names**

A project management SaaS lets each customer connect tool servers and label them freely. Its database holds names like `crm-sync`, `Café stock` and `localhost:8080`, which the app passes to Claude through the MCP connector. Before moving to Claude Sonnet 5.6, the developer wants to know which labels will survive.

Claude Sonnet 5.6 rejects an MCP server name that is empty, is too long, or has an unsupported character, such as the colon in `localhost:8080`. The result is a 400 error whose message gives the limits.

Short names built from ASCII letters, digits, hyphens and underscores need no change, so `crm-sync` and `example-mcp` are fine. For a name outside that group, such as `Café stock`, test it by sending Claude Sonnet 5.6 a request that lists the server. Rename a rejected server in both `mcp_servers` and `tools`.